A Python agent that prints a status note, then the tool being called, then any ordinary text, reads three fields from `response.content`:

```python
for block in response.content:
    match block.type:
        case "text":
            print(block.text)
        case "tool_use":
            print(f"Tool call: {block.name}")
        case "thinking" if block.thinking:
            print(f"Update: {block.thinking}")
```

The guard skips empty thinking blocks. The response comes from `client.beta.messages.create` with `model="claude-opus-5-5"`, `max_tokens=16000`, `thinking={"type": "adaptive", "display": "updates"}`, `betas=["thinking-display-updates-2026-08-18"]`, plus `system`, `tools` and `messages`. The notes printed after "Update:" are progress updates, a beta feature of the Claude Messages API.